The redeploy method of rolling back self-hosted Claude Managed Agents, which puts the old release back on the migrated database, involves an outage. Preparation runs in this order: stop the clients, give running sessions the chance to finish where they can, and stop any workers that the operator started. An old release of 0.16.x or earlier adds a step. Needed files must be copied at this point, because sessions can lose them when that release starts, and recovery is possible only on Docker Compose.